A security analyst at a publishing house sees that a junior editor opened a Claude usage report showing named colleagues. She needs to know on what basis the editor got in.

In the Compliance API feed (GET `/v1/compliance/activities`), the `claude_insights_report_attribution_viewed` activity covers views of a Smart Report's rendering that attributes findings to identified members. Its optional `admission_arm` field explains how the viewer was admitted:

- `"admin"`: an organization admin
- `"delegate"`: a member allowed to run reports on a limited scope
- `"share_recipient"`: a member the report was shared with
- `"unspecified"`

A value of `"share_recipient"` would show that the editor came in through sharing. Events recorded before the field existed do not have it set, so for older entries she cannot learn the route from this field, and her parser must accept a missing or null value.